**Composability and extensibility in the email agent demo**

Composability and extensibility are two benefits listed in the UI State and Components Specification, a design for the email agent demo in `anthropics/claude-agent-sdk-demos`. Composability means that actions, listeners and components work together: actions and listeners update UI state (persistent, structured data), and components are React views that render it in chat. Extensibility means that users can easily add new state types and new components of their own.